CA fingerprints printed from every install make up the inventory of certificate authorities (CAs) that a Claude Enterprise MCP tunnel uses. How an install is addressed depends on how it was deployed. A Helm install is identified by its own name and cluster context, and a Docker Compose install by its own deployment directory. The inventory includes installs that are stopped, along with any that share a cluster or a host.